A board-game rules assistant on `claude-sonnet-5-5` has a central worker that picks up every refused request and resends it using its own credentials, no matter which deployment produced the refusal.

That design breaks fallback credit (beta, `fallback-credit-2026-07-01`), because a `fallback_credit_token` is tied to where it was issued:

| Platform | Token is bound to |
| --- | --- |
| Claude API, Microsoft Foundry | The organization and workspace that got the refusal |
| Amazon Bedrock, Claude Models on Google Cloud (Google managed) | The caller identity, as there are no workspaces |

A token from either platform in the second row also redeems only on the platform that issued it.

Retrying from elsewhere yields a 400 error in `strict` mode, or the reasons `wrong_organization`, `wrong_workspace` or `wrong_platform`. The worker should record each refusal's origin and retry from there within 5 minutes.